**Warnings under History on a scheduled task**

**History** for a Claude Code cloud scheduled task (research preview) can show warnings that open with "The last run" or "This didn't run". A warning clears once a later run starts. One of them reads "This didn't run", then the run's time, then either "You were at the limit for tasks Claude can work on at the same time." or "Your organization was at its limit for tasks Claude can work on at the same time." The task needs no change here. Click **Run now** later, or wait for the next run.